**Decision guide: what to do with a bracketed flag in the claude-for-legal law-student plugin**

Study materials from the law-student plugin in Anthropic's claude-for-legal repository contain bracketed flags. Identify which kind you are looking at, then act on it.

**Is the flag attached to a citation?** A `[verify]` or `[verify-pinpoint]` tag marks a cite drawn from the model's knowledge or from web search. Check it against a primary source before relying on it. Citations are tiered this way so that your checking time goes where it matters.

**Is it attached to a statement of law or analysis?**

- With `[VERIFY: claim — check source]`, the statement is probably right. Confirm it in your outline, casebook, prep course or the primary source first. Expect it often from case-brief, flashcards, irac-practice, legal-writing and bar-prep-questions.
- With `[UNCERTAIN: specific reason]`, the skill lacks confidence on this call, perhaps because the rule is a minority one, the issue-spot is debatable or the jurisdiction is one it does not know well. Use your own judgment and check the source.

**Is it in an outline from the outline-builder skill?**

| Flag | Situation |
|---|---|
| `[GAP — fill from class notes]` | The skill lacks a reliable source and refuses to invent a rule; supply it from your notes. |
| `[NEEDS CASES — rule stated but no illustrating case]` | The rule is written, but no case illustrates it yet. |
| `[CHECK CLASS NOTES — professor may have emphasized something here]` | Your professor's emphasis matters, and the skill cannot know it. |
| `[EXCEPTION UNCLEAR — casebook mentions an exception, find the rule]` | An exception is known, but its detail remains unresolved. |